A Claude Code user who would rather skip the four menu selections can install a set of Anthropic's skills with a single `/plugin install` command. The plugin name comes before the `@` sign and `anthropic-agent-skills` comes after it:

```
/plugin install document-skills@anthropic-agent-skills
/plugin install example-skills@anthropic-agent-skills
```

The first line installs `document-skills` and the second installs `example-skills`, the two plugins from the anthropics/skills repository.